A prefix check runs on Claude API requests to Claude Fable 5.2 and Claude Mythos 5.2. For a thinking block, the part of a response that holds the model's reasoning, the check asks whether anything ahead of that block is different from when the model produced it. Three things are covered: the `system` prompt, the `tools`, and every earlier message. Failure yields a 400 error whose message says:

```
The block is bound to a different conversation
```